**Need a realistic fixture for a failed Claude Tag channel setup in my unit tests. Got a sample body?**

Here is one from the Claude Tag API (beta, Claude Enterprise organizations only), for a setup request whose model setting was refused:

```json
{
  "type": "error",
  "error": {
    "type": "invalid_request_error",
    "message": "settings.model: must be a model the organization is offered",
    "details": {
      "error_code": "slack_channel_set_up_settings_refused",
      "slack_channel_id": "slch_011CZkZmRt4vNq8sHbYw2KdX"
    }
  },
  "request_id": "req_018EeWyXxfu5pfWkrYcMdjWG"
}
```

The outer object carries `type`, `error` and `request_id`. Inside `error`, `message` names the refused setting and the reason, and `details` holds both the specific code and the ID of the newly set up Slack channel. This code comes with status `400`, and the channel stays set up with nothing stored.